Two gaps puzzle a consultant who deploys the same session-search tool for different clients. At one client, certain laptop sessions never show up. At another, laptop transcripts disappear after about a month. The tool reads local session transcripts (records of sessions on users' machines) through Anthropic's Compliance API.

Both patterns match how the Compliance API treats an organization's data handling arrangement. It does not capture local sessions for which zero data retention (ZDR) is in effect, so there is nothing to fetch for those sessions. For organizations with HIPAA readiness enabled, it captures Cowork and Claude Code local sessions only and stores their transcripts for 30 days, in contrast to the usual 6-year default.

The consultant asks each client which arrangement is active. Where HIPAA readiness is enabled, the tool has 30 days to read a transcript and should expect no local sessions from other apps.